The rules that Anthropic's `ant` CLI uses to pick a stored login profile also apply in Claude Code and the Claude Agent SDK. When those tools don't follow that shared resolution, look for a separate profile named `claude-code-` plus eight characters. Such a profile breaks the shared behavior when it belongs to the directory given in `CLAUDE_CONFIG_DIR`; setting that variable for a directory without its own profile leaves the resolution unchanged.